The Claude Haiku 3.5 and Sonnet 3.5 System Card gives detailed documentation of both Claude Haiku 3.5 and Claude Sonnet 3.5 in one document. It is published as a PDF file hosted on www-cdn.anthropic.com. The Model cards page of the Claude Platform documentation, at https://platform.claude.com/docs/en/resources/overview, has an entry that links to this PDF.